A bottom padding of 56.25% gives a full-width box a 16:9 shape, which is the ratio recommended for Zoom web SDK video:

```css
.video-container {
  position: relative;
  width: 100%;
  padding-bottom: 56.25%; /* 16:9 aspect ratio */
}
```

The inner `canvas` or `video` then gets `position: absolute`, `top: 0`, `left: 0`, `width: 100%` and `height: 100%`. The partner-built Zoom plugin for Claude presents this `.video-container` pattern in its HD video resolution guide under the practice of maintaining a 16:9 aspect ratio.